**Sandbox network and isolation settings in Claude Code**

Sandbox network and isolation settings need the user's approval when they arrive through server-managed settings (organization policy from Anthropic's servers) in sessions where Claude Code asks. They let the sandbox proxy read, reroute or authenticate traffic, or they weaken isolation:

- `sandbox.network.tlsTerminate`
- `sandbox.network.httpProxyPort`
- `sandbox.network.socksProxyPort`
- `sandbox.credentials`
- `sandbox.allowAppleEvents`
- `sandbox.allowNestedUserNamespaces`
- `sandbox.allowNewRepositories`
- `sandbox.enableWeakerNestedSandbox`
- `sandbox.enableWeakerNetworkIsolation`
- `sandbox.filesystem.disabled`
- `sandbox.network.allowAllUnixSockets`
- `sandbox.network.allowUnixSockets`
- `sandbox.network.allowMachLookup`

One exception applies: a `sandbox.credentials` block holding only `deny` rules or `"preset": "standard"` is exempt, as it restricts the sandbox and hands the proxy no credential.